Someone who has turned on "Always allow mailbox search" in the Claude for Outlook add-in may still be asked to approve a mail search. This happens when Claude searches through a connector, such as Microsoft 365, because a connector search follows that connector's approval and ignores the switch. By default, each connector action waits for the user's approval. Where the approval card offers it, the way to stop the questions for one connector is its own button, for example "Always allow Microsoft 365 tools".